**Building a monthly cost table for linked organizations (Python)**

A parent company that wants October's Claude cost listed per child organization needs one row per child and an amount it can read correctly. The amount is a decimal string in cents, so `"41280.000000"` equals $412.80. With a parent-level `read:analytics` key, the Anthropic Python SDK collects the figures like this:

```python
client = anthropic.Anthropic()

rows = client.beta.organization.analytics.cost.list(
    starting_at="2026-10-01T00:00:00Z",
    ending_at="2026-11-01T00:00:00Z",
    group_by=["organization_id"],
    limit=100,
)

cents_by_org = {row.group.organization_id: row.cost.amount for row in rows}
```

The method calls the cost endpoint of the beta Usage and Cost Analytics API, whose report silently excludes any child with HIPAA readiness enabled.